The help assistant for a home espresso machine brand, built on the Claude API, rarely points owners to the descaling guide, yet it chats at length about holiday plans. The developer wants a number for each problem.

Citation provision relevance addresses the first. It tracks how often a Claude customer support agent offers links or sources and how relevant they are. The benchmark is relevant sources in 80 percent of the interactions where additional information could be beneficial, so only conversations in which a link would help count toward it. Topic adherence addresses the second by measuring how well Claude stays on subject. The aim is for 95 percent of responses to relate directly to the support topic or to the customer's specific query. In Anthropic's example the topic is car insurance; for this brand it is espresso machines.